A city transit operator's admin page fetches a stored Claude spending cap by ID and, finding no number, prints "Unlimited" beside a planner's name. A reviewer questions whether that label is justified.

It is not. In the Spend Limits API for Claude Enterprise organizations, `amount` is nullable, and on a configured row a null says only that no numeric limit is set. A neutral fallback is more accurate. This Python SDK call needs an Enterprise Admin API key with `read:spend_limits`:

```python
import anthropic

client = anthropic.Anthropic()

spend_limit = client.beta.organization.spend_limits.retrieve(
    "spl_01AbCdEfGhIjKlMnOpQrSt"
)
amount = spend_limit.amount or "none"
print(f"amount: {amount}")
```

To learn what the planner can actually spend, read the member's effective row from `GET /v1/organizations/spend_limits/effective`. There, `null` means unlimited, while `"0"` means the member cannot use Claude beyond the plan's included usage.